Renaming is the fix for an MCP (Model Context Protocol) server that the API turns away once your Messages API requests target Claude Opus 5.6. Check for this if you previously ran Claude Sonnet 5, Claude Sonnet 5.5, or Claude Opus 4.1, 4.5, 4.6, 4.7, 4.8, 5, or 5.5. While reviewing that setup, users of the MCP connector should also pin their MCP tool lists, a capability that is in beta.